The operator of a self-hosted Claude Managed Agents deployment is briefed by the Keycloak administrator during realm setup. For a realm that accepts the deployment's workload authorization grants, the operator should list only the full URL of the one MCP server that the realm serves. No other server may be under that URL's path.